**Q: Beyond the label, what actually differs between a public and a confidential client when users sign in with Claude?**

Two things differ in this beta feature: how the app proves its identity, and whether it can add Linked billing.

A public client sends no credential at all, so there is no client authentication to configure and you skip that setup step.

With a confidential client, your back end (the server that you run) authenticates the app. It does so either with a client secret or with a signed JWT called a client assertion, the method named `private_key_jwt`. You configure your choice on the app's **Client authentication** tab in the Claude Console.

Linked billing can be added only to a confidential client. A public client doesn't have that option.